Hannah runs tooling for a twelve-person design agency and has been emailing zip files of several plugins whenever she changes something. She has since built a catalog folder on her laptop and wonders what kind of server it needs.

The folder is a Claude Code plugin marketplace, a directory containing `.claude-plugin/marketplace.json` and the plugins it lists, and hosting it means pushing that directory to a git host. The repository can be private.

The order matters. Hannah should push only once she can install a plugin from the marketplace on her own machine, since her users will go through the same add-and-install loop. She should also give the marketplace a top-level `name` that other authors are unlikely to choose. After the push, colleagues with access register a GitHub repository with `claude plugin marketplace add <owner>/<repo>` and install plugins by name.